**Q: What is the main thing an advisor is supposed to get out of the estate and tax brief in Claude for Financial Advisors?**

The prioritized list of flags. The estate-and-tax-brief skill, part of Anthropic's Claude for Financial Advisors plugin, checks whether a household's accounts are titled and have beneficiaries the way its estate plan intends. Each mismatch it finds becomes a flag, an item that needs the advisor's attention, and the flags are sorted into three priority tiers: High, Medium and Low. They are ranked so that the highest-consequence items are seen first. The skill's instructions describe this ranked list as "the point of the brief."